Code execution as the route for data files improved three measures at once in an Anthropic test on Claude Platform. The task had 25 questions about data. Passing the files through code execution cost 92% less, ran faster, and returned 25 of 25 correct answers instead of 7. One condition belongs with the 92% figure: prompt caching was off when it was measured.